# Pull request review: a shortened `Workflow` description

A teammate adapting Anthropic's orchestration mode example for the Claude API (Python SDK, `claude-opus-5-6`) proposes trimming the description of `Workflow`, the custom tool that runs subtasks as parallel agents:

```python
"description": "Split a large task into subtasks and run them as parallel agents.",
```

Orchestration mode is switched by mid-conversation system messages (on models and platforms that support them). Those reminders are short and point at this description, which holds the real behavioral contract. The review asks for four parts to be restored.

**1. The opt-in rule.** The original reads:

```python
"Opt-in: only use this tool when the user explicitly asks for a workflow, or when a "
"system message confirms that orchestration mode is on.\n\n"
```

The exit notice says the standard opt-in rule applies again, and this text is that rule. It also guards cost, since fan-out multiplies token usage.

**2. Standing consent.** This paragraph defines what "on" means: a workflow for each substantive task by default, a preference for adversarial verification, and solo work limited to conversational turns or trivial mechanical edits. It also says to return to opt-in when a system message ends the mode.

**3. Granularity.** Subtasks should map to separate concerns, components or questions, not to lines or file sections. The sizing anchor is concrete: a focused review of a module of a few hundred lines rarely needs more than about ten subtasks, whereas a broad audit of a large codebase can warrant a higher count.

**4. Quality patterns.** Three are named. In adversarial verification, a second wave checks the first wave's findings against the underlying material. The completeness critic is a single agent hunting for omissions. Multiphase sequencing runs understand, design, implement and review as separate calls, reading results in between.

Verdict: changes requested.